Ask Claude in the Claude for Government admin portal stays within the scope of the administrator who is asking. A question can't point Claude at an organization that this person doesn't administer, and it can't point Claude at another tenant. The limit applies to every question asked in the panel, from organization owners and tenant administrators alike.